The Dreams research preview for Claude Managed Agents, opened on May 6, 2026, turned existing agent memory into a reorganized version. A dream read an existing memory store alongside transcripts of past sessions. It then produced an output memory store in which duplicates were merged, stale entries were replaced, and new insights were surfaced. Access was by request, and dream endpoints were gated by the `dreaming-2026-04-21` beta header.